**Honestly, I'm tired of hand-writing the "agent asked for my tool, run it, post the output" plumbing in Go. Does Anthropic's SDK have anything for that with Claude Managed Agents?**

It does: the session tool runner, created with `client.Beta.Sessions.Events.NewToolRunner` in the SDK's beta namespace. For a session's custom tools (tools that your own code executes), it takes over three jobs:

1. It executes the custom tool calls that are allowed.
2. It sends each result back to the session.
3. It reconnects without your help.

Two jobs stay with you. The runner sends no tool confirmations and doesn't show you the agent's messages, so it runs beside your own event loop. Use the latest SDK release as well, because an older runner can run a call that was denied.